**Worked example: turning "Data breach" into a usable risk row**

A privacy reviewer runs the pia-generation skill, from the privacy-legal plugin in Anthropic's claude-for-legal repository, to draft a Privacy Impact Assessment (PIA):

```
/privacy-legal:pia-generation "Location sharing feature"
```

No house structure was captured, so the default template applies. Its early sections ask for specific data fields rather than "user data," along with data subjects, purpose and whether collection is new. The lawful-basis table wants a basis per purpose, with a balancing test summary for legitimate interest or a note on how consent was obtained. Data flow records collection, storage, access, sharing (with the governing data processing agreement, or DPA) and retention.

Suppose the first candidate risk is "Data breach." The skill classes this as a bad risk because it applies to everything and says nothing. Its suggested replacement reads: "Location history accessible by support staff via the admin panel without audit logging — a malicious insider could track a user undetected." That text goes into the risks table:

```markdown
| # | Risk | Likelihood | Impact | Mitigation | Status | Owner |
|---|---|---|---|---|---|---|
| 1 | [specific risk, tied to the design — not "data breach" generically] | L/M/H | L/M/H | [specific control] | Done / Planned / Gap | [name] |
```

A residual-risk assessment follows the table. The next section covers five data subject rights: access, deletion, correction, portability and objection.

Two other candidates would also be rewritten. "Non-compliance with GDPR" is circular, since the PIA exists to assess compliance, so the entry should name the specific article and the gap. "Users might not like it" is vague, whereas an unchecked marketing opt-out flag is a concrete finding. The skill aims for 2-5 real, design-specific risks and not 15 padded ones, because padding trains readers to skim.